**Worked example: two projects in the Claude apps**

Priya has a Pro plan with memory on and two Claude projects, "Garden Redesign" and "Novel Draft." She also chats with Claude outside of either project.

In a regular chat she writes, "Remember this: I prefer short bullet summaries." Claude stores memory as individual topics while she chats, not as summaries made afterward, so the preference is saved directly. Claude also saves details unprompted, and she can review or edit them in Settings whenever she likes.

She opens Garden Redesign. Every project has its own memory, and Claude uses it together with memory from chats outside of projects, so her summary preference applies. Nothing from Novel Draft's memory is used. When she mentions that planting moved to April, the new memory is saved to the Garden Redesign project, and because memory is on, Claude can also reference it in her chats outside of projects.

She wants the novel's invented details kept apart from everything else, so on the Novel Draft page she turns off "Use account memory" under Memory. That keeps the project's memory fully separate.

Back in Garden Redesign, she asks, "Can you find our conversation about soil drainage?" This uses chat search, a paid-plan feature that is enabled by default once rolled out to an account. A tool call appears in the chat while Claude runs a Retrieval-Augmented Generation (RAG) search, and that search stays within Garden Redesign. Chat search can also cover all chats outside of projects. Claude is designed not to search chats in which it has used her linked accounts in Personal Finance.